Two engineers at the same company use Claude on an Enterprise plan. One can pass her code-review workflow to colleagues; the other, Daniel, sees no such option, although the owner says sharing is switched on. The workflow is a skill, a package of specialized knowledge and instructions for Claude, and the likely difference between the two engineers is their roles. When a Claude organization uses custom roles, the organization-level sharing toggles aren't enough. Each member's role also needs the Share skills with groups capability enabled before that member can share a skill. If Daniel's role lacks that capability, the option stays hidden for him even while his coworker has it. The right move for anyone who doesn't see the option to share is to check with the organization owner.